Two needs rule out `thinking: {"type": "between_tools"}` on Claude Sonnet 5.5. If a conversation must shift effort midway, the beta per-message `output_config.effort` gets a 400 error under that setting whenever its value departs from the current level. If a request carries no tools and the task takes a few steps of working out, the setting yields an answer with no prior thinking and reduced accuracy. Both needs are met on the Claude API by adaptive thinking.